Skippers chat with a sailing logbook assistant over multi-day passages. Its backend regenerates the first message with the latest position and attaches the forecast to each outgoing message, yet saves only what the skipper typed.

On a model with preserved thinking, such as Claude Haiku 5.5, the next Claude API request then puts different content before the same thinking. That can invalidate the thinking, fail the prefix check, and return a 400 error. Three habits prevent it:

1. Build `system` and the first message once, and resend them unchanged on every request.
2. State a new position or forecast only when it changes, in its own text block of the user message about to be sent, after any tool results, and leave it there.
3. Save whatever the backend added together with the message it was added to, so the history is replayed as sent.